Zero results from an automated code search looked like good news to a bike-shop repair advisor's developer, who was ready to tick "compatible with Claude Fable 5.2" on the release list. The app, though, trims history through a helper with an unusual name and shape.

Claude Fable 5.2 has preserved thinking on the Claude API, which means edits to already-sent content drop later reasoning or fail the request. `prefix_diff.py --scan` matches regex patterns, and an application can always express an edit in a form those patterns don't know. Empty output is therefore no proof of compliance. The instrument for detecting edits is the pair diff, which compares consecutive captured requests and reports `MATCH` or `MISMATCH`:

```text
python3 shared/preserved-thinking-migration/prefix_diff.py captures/conversation-0001.jsonl
```

A pair with 0 replayed thinking blocks in the later request proves nothing either. The manual code checklist remains mandatory.